**Q: Suppose the same kind of `TODO(port)` keeps turning up all over the ported code. What does the migration kit want Claude to do about the pattern?**

The post-parity burndown prompt in Anthropic's Claude Code Migration Kit, `prompts/06-post-parity.md`, reads a repeated pattern as a fault in the migration rulebook. Its wording is: "A recurring marker pattern is a rulebook indictment, same as ever: queue the amendment for me." The markers in question are `BUG(port)`, `TODO(port)` and `PERF(port)`, which record what the bug-for-bug port deferred. When Claude sees a pattern recurring among them, its instruction is to queue a rulebook amendment for the user, the "me" in that sentence.